**Must I add the code execution tool for web search dynamic filtering to work?**

*Dynamic filtering has Claude run code over search results, so I assume I need to list code execution in `tools` alongside web search. Right?*

You can leave it out. It's true that dynamic filtering invokes web search from within code execution, but the Claude API arranges that for you. On `web_search_20260209` and later, the tool's `allowed_callers` field, which governs whether Claude calls search directly or from code, has the default `["code_execution_20260120"]`. Whenever filtering runs, the API provisions the code execution that the request requires. One entry in `tools` is sufficient, shown here in Python:

```python
tools=[{"type": "web_search_20260318", "name": "web_search"}]
```

This applies to models that offer dynamic filtering: Claude 4.6 and later, plus Claude Mythos Preview.